**A clinical-note-extract run, in order**

The clinical-note-extract skill belongs to Anthropic's experimental Claude for Healthcare plugin, which is not validated for clinical use. It follows one path for any number of notes, and its `SKILL.md` file orchestrates four steps: define, extract, validate and report.

**First, define.** The run starts from a schema, the list of variables to pull from each clinical note.

**Second, extract.** The schema goes to `workflows/extract-batch.js`, which runs one worker per note and enforces the schema on the output. Each worker is the `note-extract-worker` subagent, defined in `agents/note-extract-worker.md` with `tools: []`. Note text is untrusted, and since the worker has no tools, that text structurally cannot reach write or network tools. A worker follows the 7 hard rules in `references/rules.md` and sees exactly one note in a clean context, which avoids in-context batching and recall collapse. It returns only what it read: `value`, `span` (the verbatim supporting text), the three assertion axes (`presence`, `temporality`, `experiencer`), `unit` and `null_reason`.

**Third, validate.** The records return to the calling session for a validation pass, consisting of a span check and per-system code lookup. That session runs each field's `check`, such as a terminology lookup, range, date or pattern, and attaches the results.

**Fourth, report.** The report follows validation.

**Afterwards, clean up.** The `records.json` output holds whatever PHI (protected health information) was in the notes. The skill's README says to treat the run directory under `~/.claude/data/healthcare/clinical-note-extract/` as local working state: it is not copied to shared storage without explicit instruction, and it is deleted when the run is done.